Sending Messages API traffic through the intended Enterprise Frontier Safeguards (EFS) workspace on Claude Platform starts with identifying the credential type. With a Developer API key limited to a single workspace, the scope of the key settles the matter. If a credential spans several workspaces, name the one you want in the `anthropic-workspace-id` header. For a federation token whose rule spans several workspaces, make the selection during the federation token exchange by setting `workspace_id`.